**Gateway spend limit and Remote Control folders in VS Code**

*Q: My company routes us through a Claude apps gateway. Can I see my spend limit without leaving VS Code? Separately, a Remote Control session ran in a different folder on this same laptop, and I'd like to get to it quickly.*

A: Claude Code 2.1.359 (January 5, 2027) covered both in VS Code. It added the spend limit of a Claude apps gateway to Account & usage, so look there for the limit. It also added an "Open folder" button for a Remote Control session that ran in another folder on the same computer. That button is for sessions from a different folder on the machine you're using, as yours is.